The Zoom plugin's Video SDK Unity runbook covers teardown and upgrades in step 5, "Confirm Cleanup + Upgrade Posture." A Zoom Video SDK Unity app should leave or end the session and release helper/client resources. It should remove listeners so that callbacks are not duplicated on rejoin. Before deployment updates, SDK version compatibility should be re-checked. The runbook is in the partner-built Zoom plugin of Anthropic's knowledge-work-plugins repository.